Sofia writes the request parser for a Model Context Protocol (MCP) client. A library-catalogue server sends a question for the user that carries a message and a schema but never says what kind of question it is, and her parser rejects it as malformed.

Her parser is too strict. These questions are elicitation requests, sent with the method `elicitation/create`. In the 2026-07-28 specification they MUST include two string parameters. The first is `mode`, either `form` or `url`. The second is `message`, human-readable text explaining why the interaction is needed. There is one exception: for backwards compatibility, form mode requests MAY omit `mode`, which then defaults to `"form"`.

Clients MUST treat a request without a `mode` field as form mode, so Sofia should render the form. The exception does not extend to URL mode requests, which must state their mode, or to `message`, which every request needs.